# Decision guide: which shared-channel message did Claude Tag post?

Claude Tag, which is Claude in Slack, has several messages about channels shared across workspaces. They read alike, yet they have different causes, so match the exact text before changing a setting. Three of them are compared here.

| Message begins | Kind | Why it appears | What to do |
| :- | :- | :- | :- |
| "This channel is shared across multiple workspaces, and Claude can't verify whether it includes guests" | Refusal | The guest check failed: **How should Claude work in channels with guests** is **Restrict** for the channel's scope and membership can't be verified, most often because of sharing across an Enterprise Grid organization | Use a channel that belongs to a single workspace |
| "This channel is shared among several Claude workspaces" | Refusal | The Enterprise Grid workspaces sharing the channel are paired to different Claude organizations | Move to a single-workspace channel or to a DM |
| "This channel is open to more than one Slack workspace" | Notice | The workspaces sharing the channel all belong to your Claude organization | Nothing is broken |

The first row is about guests, not about sharing as such. Its fix applies when the reply does not say the channel is shared with a workspace Claude hasn't been added to; a reply that does say so has a separate remedy, in which a Slack org admin adds the app there.

Settings can't clear the second row. No single organization's settings cover that channel, so Claude declines whatever the guest policy or any scope setting says.

Only the third row comes with an answer. Claude posts the notice in the thread, explaining that it "uses your organization's default settings here, not workspace- or channel-specific ones", and then goes on to handle the request.